Two regional bus operators use the same timetable assistant. One runs Claude through Amazon Bedrock (bedrock-runtime), the other through Claude Models on Google Cloud (Google managed). The developer's roadmap has an item for both: let an agent read the printed timetables, with each file uploaded once and reused by ID.

Both parts of that item need revisiting. For these two platforms, PDF support is listed for the Messages API only, with no entry for Managed Agents. It covers all Claude models, and it is limited to base64 sources, meaning the encoded PDF travels in the request itself. What fits is a Messages API call whose `document` block has this `source`:

```python
{"type": "base64", "media_type": "application/pdf", "data": pdf_data}
```

PDF support in Managed Agents is listed for the Claude API, Claude Platform on AWS, Claude Models on Google Cloud (Anthropic managed), and Amazon Bedrock, the last with base64 sources only.